**Custom questions, custom insights and recommendations: questions and answers**

Smart reports on Claude Enterprise plans (off by default until enabled in organization settings) have Claude read a sample of a team's transcripts and write up its findings. Two features let an organization direct that analysis, and one section gathers what to do next.

*How do I steer a report toward what I care about?*
Select a template before running the report. It can be a pre-built template or one you've saved, and it steers the analysis toward its questions. You can customize those questions to your own requirements.

*Where do the answers appear?*
Answers to custom questions get their own section, together with the sessions that informed them.

*Can I ask anything?*
No. You can't ask questions about restricted topics.

*How is the Custom insights section different?*
Custom insights are questions your organization added that Claude answers for every analyzed session. The section shows each answer with its share of sessions and its share of spend, and selecting a bar shows the sessions behind it. A custom insight suits a question whose answers you want counted across sessions, while the custom question section gives an answer with its supporting sessions.

*Where are the report's suggestions collected?*
In Recommendations, a single list. It includes recurring workflows to turn into skills, examples of complex work from across the team, and rules to add to your code repository.

*How do I get one finding to the person who can act on it?*
Share the finding as an artifact. A suggested repository rule, for instance, can go to the engineers who maintain that repository.